**Why Gmail may be missing from a connector list**

A member of a Team or Enterprise organization who opens their connector list in Claude and sees no Gmail entry is probably waiting on an organization setting: an Owner or Primary Owner has to enable it first. The plan itself isn't the obstacle. All six Claude plans (Free, Pro, Max, Ultra, Team and Enterprise) include the Gmail connector, Claude's link to your Google email.